**Replacing an EFS bucket programmatically**

To move a workspace to a different Amazon S3 bucket through API requests, work in this order: registration of the replacement bucket, activation, and finally an attach request carrying the replacement's ID. These are Admin API operations for customer-owned storage in the Enterprise Frontier Safeguards (EFS) beta. A workspace may reference the outgoing bucket in a second field as well. One request covers both, so put the replacement's ID in `transcripts_storage` whenever that field still points to the outgoing bucket.